**Q: `workspace_id` is null in some of my Claude cost rows. Which workspace is that?**

That's the default workspace. In the legacy Usage and Cost API for Claude Console organizations, anything attributed to the default workspace carries `null` for `workspace_id`, in place of an ID such as `wrkspc_01JwQvzr7rXLA5AGx3HKfFUJ`.

The rule covers both usage and costs, so expect it from `/v1/organizations/usage_report/messages` as well as `/v1/organizations/cost_report`. If you request `group_by[]=workspace_id` to allocate spend among teams, map `null` to a label like "Default workspace" in your own report. Dropping rows with an empty workspace value would remove the default workspace's spend from your totals.